**What's the fastest way to try Claude for Sheets? Do I have to build a spreadsheet from scratch?**

You don't need to begin with a blank file. According to a reference answer in the Claude Cookbook's retrieval augmented generation (RAG) guide, published July 2, 2024, the quick way to get started with Claude for Sheets is to make a copy of a provided Claude for Sheets template workbook.

In that guide's recorded evaluation, a generated answer broke the process into more detailed steps. The judge, Claude 3.5 Sonnet, marked it correct because its fundamental message was identical: copy the provided template workbook. This advice reflects Claude for Sheets as described at the guide's July 2024 publication.